**Q: We built an internal Claude Code plugin and everyone is supposed to use it. I assumed all we can do is ask people nicely to switch it on. Is that right?**

No, an administrator can require it. Claude Code's managed settings include a control that force-enables plugins for the organization, so having the plugin on doesn't depend on each member choosing it.

Force-enabling also interacts with a second managed control. If the administrator limits hooks, the shell commands that run at points in Claude Code's lifecycle, the hooks from force-enabled plugins remain allowed, alongside hooks from managed settings. Since any plugin can execute code with each user's privileges, read its hooks, MCP server definitions and `bin/` files before you force it on.